**Icon safety requirements in SEP-973**

SEP-973, a Model Context Protocol (MCP) proposal created on 2025-07-15, places two MUST-level duties on consumers of icons. First, consumers MUST take steps to ensure that URLs serving icons are from the same domain as the client/server or from a trusted domain. Second, they MUST take appropriate precautions when consuming SVGs, since an SVG can contain executable JavaScript. The current MCP specification remains the authority for any requirement revised after finalization.